# Briefing: Schwab Alerts and the Status Feed in Claude for Financial Advisors

**The one tool with a side effect.** The Schwab read rules in Anthropic's Claude for Financial Advisors plugin state that every Schwab tool reads, and that one of them also changes something. `schwab-as-list-alert-details` marks each alert it returns as viewed in the advisor's Schwab alert inbox, and it does so in the advisor's name. The rules instruct Claude never to call it to fill a field. The call is allowed only when the advisor asks what an alert says, and Claude must first warn the advisor that reading the alert marks it as viewed.

**What an ordinary read uses.** `schwab-as-list-alerts` returns each alert's subject, type, priority, status, reply type and date, which the rules describe as all a read needs. An alert is open if either of two conditions holds: its status is New, or its reply type asks for action. The service-request status feed only reads, so Claude may use it.

**Dates.** Alert and status-feed dates are in Eastern Time. The end date defaults to now, and the rules say to omit it, since an end date later than the present moment in Eastern Time is refused. Alerts reach back 18 months at most. The status feed reaches back 90 days at most.

**Identifiers.** Alert IDs and feed IDs are never returned. The same ban applies to position, lot and transaction IDs, and to taxpayer IDs, which stay out even in masked form.